The company newsletter guide in the internal-comms skill of Anthropic's anthropics/skills repository covers the case where Claude cannot reach the tools it lists: Slack, email, calendar, documents and external press. Claude can tell the user directly that responses would be better with access, and it can ask what the user wants covered. The job then consists mostly of polishing that material and fitting it to the newsletter format.